**Q: We consented to Anthropic's hosted Microsoft 365 connector ages ago. I assume our Claude Desktop users got write access automatically when it was added?**

They did not get it automatically. A tenant that approved the remote Microsoft 365 connector before Anthropic added the write scopes stays read-only until those scopes are approved.

The write scopes for the remote connector used by Claude Desktop on 3P are:

- `Mail.Send`
- `Mail.ReadWrite`
- `MailboxSettings.ReadWrite`
- `Calendars.ReadWrite`
- `Files.ReadWrite.All`
- `ChatMessage.Send`
- `ChannelMessage.Send`
- `Chat.Create`

To check where your tenant stands, open **M365 MCP Server for Claude** under **Enterprise applications** in the Microsoft Entra admin center and look at its **Permissions** page, which shows the scopes your tenant has approved.